To locate the Claude Managed Agents calls on an Anthropic Java SDK client, start from what needs creating. An agent comes from `client.beta().agents().create`, an environment from `client.beta().environments().create`, and a session from `client.beta().sessions().create`. Every one of these paths passes through the same first step, the beta namespace reached with `client.beta()`, which is where the Java SDK places Managed Agents.